**Code review: OAuth handling in an MCP client**

The change under review adds OAuth authorization to a Model Context Protocol (MCP) client for HTTP-based servers, targeting MCP version 2026-07-28. Its logic, in outline:

```text
1. Fetch authorization server metadata and use it as is.
2. Open the browser.
3. On redirect with an error: show the error to the user.
4. On redirect with a code: normalize iss and the issuer, then compare.
   If iss is absent, skip the check.
5. Send the code to token_endpoint.
```

**Step 1.** Two checks are missing. The metadata's `issuer` must be identical to the issuer identifier used to build the metadata URL, or the client must not use the document. The client must also refuse to proceed when `code_challenge_methods_supported` is absent, because that authorization server doesn't support PKCE.

**Step 2.** Record the `issuer` from the validated metadata before opening the browser.

**Step 3.** Validation of `iss` covers error responses too. When it fails, the client must neither act on the error nor display it.

**Step 4.** Remove the normalization, since neither value may be normalized before the comparison. Skipping the check is also wrong when the authorization server advertises support for `iss`; in that case a response without it must be rejected. The redirect carries a `code` and the `state`, plus `iss` when the server supports RFC 9207, and this step never reads `state`. A response whose `state` is missing or differs from the value sent should be discarded.

**Step 5.** The code alone is not enough. Send the PKCE verifier and the same `resource` value used in the authorization request. Expect an access token, and treat the refresh token as optional, because returning one is the authorization server's choice.